Kwame is building a language-practice app for phones with React Native. Since the app is written in TypeScript, he expects to add Anthropic's library to the mobile project and call Claude from the device.

That setup is unsupported: the Anthropic SDK for TypeScript (`@anthropic-ai/sdk`) does not support React Native at this time. The library provides access to the Claude API from server-side TypeScript or JavaScript applications.

The supported place for his Claude calls is a backend. Kwame can write a small service on a runtime that the SDK does support, such as Node.js 20 LTS or a later non-end-of-life version, Bun 1.0 or later, Cloudflare Workers or the Vercel Edge Runtime. The service calls `client.messages.create`, and the phone app talks to the service. Anyone interested in other runtime environments can open or upvote an issue on the SDK's repository.